To collect first-hand accounts of how people vet Claude's output, Anthropic's researchers had a Claude-powered qualitative interviewer hold the research conversations with Claude Academy participants. Consent was handled through that interviewer's standard consent flow. The tool is called Anthropic Interviewer, and the transcripts it produced became the basis of "How people check Claude's work", the Anthropic Education Report that carries the date September 10, 2026.